**A roadmap step that is already done**

The schedule for a gardening-advice app opens with "Phase 1: turn the model into an assistant." Its author assumed that Claude arrives as a raw text predictor that the team must first shape into something helpful.

Claude is not a bare language model. Built by Anthropic as an AI assistant for life and work, it is based on a large language model that has already gone through further training. It has been fine-tuned, meaning trained on additional data after pretraining, to be a helpful assistant. It has also been trained using RLHF, reinforcement learning from human feedback, a technique for getting a pretrained model to behave consistently with human preferences.

The team can strike Phase 1. Doing its own fine-tuning is not currently offered through the Claude API in any case, and anyone wanting to explore that should ask their Anthropic contact.